# Decision guide: where should a command run when you use Claude Code?

Three places are available for a shell command during a Claude Code session: shell mode, the background, and a separate terminal.

**Does the command ask for a password or a confirmation?** Run it in a separate terminal. The Claude Code CLI gives you no way to type into a shell mode command while it runs. Lacking your input, the command might carry on with an empty password or with its default answer, and that default can be yes.

**Do you know the exact command and want Claude to see the result?** Use shell mode, which you enter by putting `!` in front of the command:

```bash
! git status
```

The command runs directly, with no interpretation or approval by Claude. You see progress as it happens, and the command and its output are added to the conversation context. If you rely on sandboxing, keep in mind that shell mode commands run outside the sandbox in most sessions even when sandboxing is on.

**Will it run for a long time?** Send it to the background so that you can continue working. Common choices are builds with webpack, vite or make, package managers such as npm, yarn and pnpm, test runs with jest or pytest, development servers, and long processes such as docker or terraform. Ask Claude Code in your prompt to run the command in the background.

**Did it turn out slower than you expected?** Press `Ctrl+B` to background a regular Bash tool invocation that is already running. The same key works on a long shell mode command. Under tmux, press `Ctrl+B` twice because of tmux's prefix key.